Before launch, the lead developer of a bike-share dispatch assistant wants a one-line answer for each background job: what can this job's Anthropic token actually do? The jobs sign in with Workload Identity Federation, which exchanges a JWT from the company's identity provider for a short-lived Anthropic access token under a federation rule.

Two settings give the answer. One is the `oauth_scope` on the federation rule. The other is the `organization_role` (`developer` or `admin`) of the service account that the rule targets. The token's effective permissions are the intersection of the two.

The scope acts as a ceiling that the minted token can never exceed, however broad the role is. A job whose rule has `workspace:developer` and whose service account is `admin` therefore gets Claude API access in the rule's workspace only, because the scope caps the token below the role.